**Q: I heard the sample rubric in the hiring-screener skill doesn't ask for a degree or a minimum number of years. Is that on purpose?**

A: It is. The hiring-screener skill in Anthropic's Small Business plugin includes a worked sample rubric for a Commercial Service Tech role at a made-up company, Okonkwo Mechanical, and it calls attention to what is left out: no degree, no "professional appearance," and no minimum years figure that would exclude a strong two-year tech. What remains are items such as EPA 608 Universal certification and commercial rooftop unit experience. The example illustrates that everything listed should be something the owner would defend out loud to the person who was not hired.